`loadConfig()` is a C++ function in the Zoom plugin's Meeting SDK Bot (Linux) guide that returns a `BotConfig` struct of bot settings. It starts from the defaults and overrides them with `BOT_JOIN_RETRY_ATTEMPTS`, `BOT_JOIN_RETRY_INTERVAL_MS`, `BOT_RECONNECT_MAX_ATTEMPTS` and `BOT_RECONNECT_BASE_DELAY_MS` when those environment variables are present. The guide recommends this approach for production. Each override follows the same pattern:

```cpp
if ((env = getenv("BOT_JOIN_RETRY_ATTEMPTS"))) {
    cfg.join_retry_attempts = atoi(env);
}
```